# Decision Guide: Which Check Fits a Zoom Video SDK Symptom on macOS?

The Zoom plugin for Claude, found at `partner-built/zoom-plugin` in Anthropic's `knowledge-work-plugins` GitHub repository, includes a "macOS Common Issues" guide for the Zoom Video SDK. That guide has four headings: "Session join fails", "Camera/mic/share unavailable", "Render or participant state mismatch" and "Framework/load issues". The questions below route a developer through the first three.

**1. Does the attempt to join a session fail?**
If so, the guide recommends two checks:
- Look at whether the token is valid and whether it has expired.
- Make sure the Video SDK credentials used by the app match the ones used by the backend.

**2. Is the camera, the microphone or sharing unavailable?**
The guide splits this into an operating-system check and an app-state check:
- Review the macOS privacy permission prompts and the app's entitlements, which are the capabilities the app declares.
- Confirm which device is selected and whether the session is in an active state.

**3. Does the rendering or the participant state in the interface look wrong?**
The guide's advice concerns event handling and lifecycle:
- Reconcile the app's UI updates with the order of delegate events, the callbacks through which the app learns of changes.
- Handle reconnects and window lifecycle transitions explicitly.

A symptom that involves a framework or loading matches none of these three questions. It belongs under the guide's fourth heading, "Framework/load issues".